**I sent plain agent ID strings in my coordinator's roster on Amazon Bedrock, but the response shows objects with version numbers. Why?**

The response shows the resolved roster. In the beta Claude Managed Agents API on Amazon Bedrock, a Create Agent request can list the agents a coordinator may spawn as ID strings, versioned references, or `{"type":"self"}`. The returned agent object resolves each one to a specific version, so every entry in `multiagent.agents` comes back with `type: "agent"`, an `id` and a numeric `version`. The `multiagent` object itself has `type: "coordinator"`. For a single-threaded agent there is no roster at all, and `multiagent` is null.